**Q: I'm just starting with the Anthropic TypeScript SDK. How do I make a new memory store, and how do I see the ones I already have?**

Both operations are on `client.beta.memoryStores`, where `client` is your SDK client instance. Memory stores are part of the SDK's beta namespace, so the `beta` segment belongs in the call.

To make a store, call `create` with a params object. It sends POST /v1/memory_stores and returns a `BetaManagedAgentsMemoryStore`. To see existing stores, call `list`, which sends GET /v1/memory_stores and returns a `BetaManagedAgentsMemoryStoresPageCursor`. Neither method takes a store ID as a positional argument.

```ts
client.beta.memoryStores.create({ ...params }); // POST /v1/memory_stores
client.beta.memoryStores.list({ ...params });   // GET /v1/memory_stores
```